Fathom's listing in the Claude marketplace makes three short claims about working with the plugin: "No copy-pasting summaries. No context switching. Just better outputs, faster." The first two say that a user no longer has to copy and paste meeting summaries or switch context. The third says that outputs are better and arrive sooner. All three are the listing's own claims about the Fathom plugin.